On a help desk at a publishing firm, Ingrid is building a lookup tool for tickets in which someone says their attempt to sign in was stopped. She needs to know what a matching record looks like.

Anthropic's Compliance API lists such records at `GET /v1/compliance/activities`. The type `abuse_decision_received` means that an external anti-abuse service reported a consequential decision about a sign-in or sign-up attempt. The example 200 response shows one, with placeholder values:

```json
{
  "actor": {
    "api_key_id": "api_key_id",
    "ip_address": "ip_address",
    "user_agent": "user_agent",
    "type": "api_actor"
  },
  "decision": "blocked",
  "id": "id",
  "abuse_session_id": "abuse_session_id",
  "created_at": "2019-12-27T18:11:19.117Z",
  "organization_id": "organization_id",
  "organization_uuid": "organization_uuid",
  "type": "abuse_decision_received"
}
```

Eight fields appear: `actor`, `decision`, `id`, `abuse_session_id`, `created_at`, `organization_id`, `organization_uuid`, and `type`. Ingrid's tool can match on `type` and display `decision`, whose example value is `"blocked"`.